`context_management` and `compaction` are two Claude API request fields that must never appear together in one request. The `compaction` field belongs to on-demand compaction (beta `compact-2026-09-04`) and asks for a signed summary block of the messages sent:

```json
"compaction": {"type": "summarize"}
```

A request body that includes this field leaves `context_management` out, so code that assembles requests from shared defaults should remove it when building the compaction request.